**Worked example: a 5xx while adding `offline_access`**

A customer linked with `billing:attribution` approves `billing:attribution offline_access`, and the code exchange answers with a 5xx response. Your next move is to send them through approval a second time with `billing:attribution offline_access`, the new scopes. A successful exchange ends the matter. An `invalid_grant` answer calls for one more action: unlinking them and having them link afresh. That sequence is the recovery for a failed scope change in Claude Platform's Linked billing beta.